**Dates for Code with Claude 2026, by city?**

Anthropic scheduled its Code with Claude developer conference for three dates in 2026, one per city:

- San Francisco: May 6, 2026
- London: May 19, 2026
- Tokyo: June 10, 2026

These dates come from Anthropic's announcement of March 18, 2026. San Francisco was set to go first and London to follow later in May, with Tokyo as the only June date. Anthropic described the conference as a full day for developers and founders, featuring live workshops, demos of the latest capabilities, and 1:1 office hours with the teams behind Claude.